The sole backend developer at a wedding-planning marketplace is writing a Python script that reviews the company's workspaces and API keys each month. She has drafted code to load a secret from a file and attach it to every request, and she isn't sure which secret to ask for.

Most Admin API endpoints, which manage the Anthropic organization, take one of two API keys. One is an Admin API key, which begins `sk-ant-admin` and is created in the Claude Console by an organization admin. The other is an organization-scoped API key linked to a user or service account.

Her loading code is unnecessary, because the default SDK client and the `ant` CLI read the key automatically from the environment:

```bash
export ANTHROPIC_API_KEY=sk-ant-admin...
```

Some endpoints refuse API keys. Service accounts, federation issuers and federation rules, for example, require an `org:admin` OAuth token.